**Since adding a hook that reformats Claude's replies, output in my terminal feels sluggish. Is the hook the cause, and what happens if it takes too long?**

It can be. With the `MessageDisplay` event in Claude Code, messages are shown in batches of completed lines, and in the terminal Claude Code waits for your hook to return before it displays each batch. A long message triggers several calls, so any slowness in the hook is felt repeatedly. Keep the script fast.

The default timeout for this event is 10 seconds. If the hook times out or fails, nothing is lost from the screen: Claude Code displays the original text instead of a replacement.